**New to this, sorry. In the worktree Claude Code made, my big Git LFS assets aren't the real files anymore. My coworker doesn't have the problem. Did I break something?**

Those are LFS pointer files, and the likely difference is how each of you installed Git LFS. `git lfs install --local` puts the LFS filter in the repository's own `.git/config`, and with that setup a worktree created by Claude Code gets pointers in place of the real files. Plain `git lfs install` writes to the global git config, which isn't affected. To fetch the real files, run this inside the worktree:

```bash
git lfs pull
```